The Metricool Social Media Management plugin for Claude contains guided skills for scheduling a first post, reviewing 30 days of social account results and finding posting times. These skills work through two things: the Metricool connector and the user's own Metricool sign-in. The plugin is made by Metricool Software S.L.